The API service is the form in which a Claude-powered support chatbot gets deployed for real-time support. Anthropic's sample chatbot, Eva, an assistant for Acme Insurance Company, is written as Python functions that are called inside Streamlit, a Python framework that supplies a chat interface for a test deployment. That arrangement does not serve as the real-time deployment. A team that wants Claude answering customers live needs the API service, and one approach is to wrap the code as an HTTP service.